Cross-checking a large body of results, like auditing, migrating or researching in depth, is an example of work that has many pieces, can proceed in parallel, or runs long and should finish sooner. In Claude Managed Agents (beta), such jobs suit a program that the agent writes to run many agents in the background, known as a dynamic workflow. Each of those agents consumes tokens. The control for that spending is the session budget, which covers runs too and takes its amount in cents ("500" is $5).